The Compliance API Security posture endpoint, `GET /v1/compliance/organizations/{organization_id}/security_posture`, evaluates every security control at the moment it is called. Its response carries an `evaluated_at` field, which holds the time of that evaluation. Each new request runs the evaluation again, so the timestamp describes that particular call. An abridged response shows the field:

```json
{
  "type": "security_posture",
  "organization_id": "91012d09-e48b-438e-a489-1bebfd8fa6f9",
  "evaluated_at": "2027-02-09T09:00:02.417305Z"
}
```